**Getting a structured answer from a subagent in a listener**

When a listener's handler in the email-agent demo (Anthropic's claude-agent-sdk-demos repository, TypeScript) needs an agent's answer in a fixed shape, it supplies a `prompt` string together with a JSON Schema. The `schema` must have `type: "object"` and `properties`, and it may list `required` keys.

```typescript
const result = await context.callAgent<{ isUrgent: boolean }>({
  prompt: `Is this email urgent? ${email.subject}`,
  schema: {
    type: "object",
    properties: { isUrgent: { type: "boolean" } },
    required: ["isUrgent"]
  }
});
```

The options type is `SubagentOptions`, and the `ListenerContext` method that accepts it and returns `Promise<T>` is `callAgent`.